The first use of an Amazon S3 bucket for customer-owned storage in Enterprise Frontier Safeguards (EFS, beta) ties the bucket, its name, its key, and its roles to that Anthropic organization. First use happens when you select the bucket for a workspace and save, or create a workspace with it. In the Admin API, it is the first attach request that succeeds. Treat the tie as permanent, and do not plan on another Anthropic organization using any of those four things for customer-owned storage.